**Q: Two statements about Enterprise Frontier Safeguards seem to clash: it's "internal use only," yet companies with public Claude products apply. Which is right?**

Both are. The first describes how Enterprise Frontier Safeguards (EFS, in beta) may be used: it is for your organization's internal use only, unless Anthropic approves your company to offer EFS to your customers. The second describes who may apply: a company can still submit an application when people outside it use a product that it built on Claude. The application covers internal use. Whether it also covers the product depends on whether the product is a promptable offering, one where outside people prompt the model and get open-ended responses. Such a product isn't covered.